**Q: I swapped Claude Sonnet 5.5 for Claude Sonnet 5.6 and my `between_tools` setting now gives a 400. I thought that was the way to turn thinking off on Sonnet?**

It was on Claude Sonnet 5.5, but Claude Sonnet 5.6, the current Sonnet, doesn't allow thinking to be turned off, so the `between_tools` thinking type returns a 400. Remove it from your requests. Check effort as well: the default on Claude Sonnet 5.6 is `medium`, down from `high` on Claude Sonnet 5.5, so set it explicitly if you want `high`.

Pricing hasn't moved: $2 input and $10 output per million tokens (MTok), with cache reads at $0.10 per MTok. The context window is 1M tokens and max output is 128K.